**Q: I asked Claude Code for parallel help and now I see several agents listed in the panel under my prompt. That means my team is up and running, yes?**

Not necessarily. Claude sometimes uses subagents instead of creating an agent team, and subagents show up in the very same agent panel as teammates. Rows in that panel therefore don't prove that a team formed. The distinction matters because subagents report results back to the main agent, while teammates communicate directly with each other. If Claude spawned subagents, repeat the request and say explicitly that you want an agent team. Teams are experimental, so they also need `CLAUDE_CODE_EXPERIMENTAL_AGENT_TEAMS` set to `1` and an interactive session.